**A `multiagent` block with workflows, subagents and an advisor**

The `multiagent` block of a Claude Managed Agents agent (beta) can carry `workflows`, `subagents` and `advisor` together under the `multiagent_20261001` type. In this JSON, workflow runs may use one existing agent, two agents are listed as subagents for direct delegation, and `claude-opus-5-6` serves as the advisor model. Amazon Bedrock accepts only the `coordinator` type and has no advisor models.

```json
{
  "multiagent": {
    "type": "multiagent_20261001",
    "workflows": {
      "type": "enabled",
      "predefined_agents": [{ "type": "agent", "id": "agent_01Lm4cV8yQ2tNs7XbKdR5h" }]
    },
    "subagents": {
      "type": "enabled",
      "predefined_agents": [
        { "type": "agent", "id": "agent_01J8XkN5uT3vHpLqRfWdY2" },
        { "type": "agent", "id": "agent_01HqR2k7vXbZ9mNpL3wYcT" }
      ]
    },
    "advisor": { "type": "enabled", "model": "claude-opus-5-6" }
  }
}
```